Rosa manages inventory for a chain of garden centers. The report that the team's Slack bot posted shows a surprising total, and she asks the bot's maintainer how the agent got there. He was about to add print statements and rerun the job.

He can look at the run itself. In the Claude Cookbook's Python Slack data analyst bot (April 8, 2026), each mention creates a Claude Managed Agents session, and that session can be opened in the Console under Sessions to watch the full trace. The Slack thread carries progress updates and the finished report, while the Console holds the trace.

To find Rosa's run, he can go by its title. The bot sets the title from the question when it calls `client.beta.sessions.create`, keeping only printable characters and cutting it to 80 characters.